**Reading a platform name: who manages it, who hosts it**

Two cloud platforms offer Claude in two variants each, and the words in parentheses after the name change what is listed for interleaved thinking, the reasoning Claude performs between one tool result and its next action.

On Google Cloud, the variant determines which APIs appear. Claude Models on Google Cloud (Anthropic managed) lists interleaved thinking for both the Messages API and Managed Agents. Claude Models on Google Cloud (Google managed) lists it for the Messages API and nothing else.

On Microsoft Foundry, the variant makes no difference to the API. The option hosted on Anthropic and the option hosted on Azure both show interleaved thinking under the Messages API alone, and Managed Agents has no entry in either. The word "Anthropic" in a platform name is thus no sign of a Managed Agents listing.

One pair of variants matches across clouds. Anthropic-hosted Foundry and Google-managed Google Cloud support the same models for the feature. Available on the Messages API are Claude Fable 5, 5.1 and 5.2; Claude Mythos 5, 5.1 and 5.2; Claude Opus 4.6, 4.7, 4.8, 5, 5.5 and 5.6; Claude Sonnet 4.6, 5, 5.5 and 5.6; and Claude Haiku 5.5.

Data handling is stated by endpoint. For interleaved thinking the applicable endpoint is `/v1/messages`, where the HIPAA status is Eligible and the zero data retention status is Eligible with restrictions that apply to Covered Models.